# Five mistaken beliefs about the Claude advisor tool

The advisor tool (beta) lets the model running the loop, the executor, consult a frontier model on demand.

**"Attaching an advisor can't lower my score."** It helps only when consulted, and rarely consulting pairings scored within run-to-run noise of the executor alone or lower in Anthropic's tests. On Chartography, Claude Opus 5.5 at `low` asked its Claude Fable 5.1 advisor on 1 task out of 300 and scored 61.7, 7 points short of the executor alone, at about equal cost.

**"An advisor that is never called is free."** Its definition adds about 1,000 prompt tokens per request regardless, which is why you should measure the consult rate on your own tasks. With prompt caching, a multi-turn loop pays the cache-read price for the definition after the first request, so short, single-request tasks feel it most.

**"A system prompt will fix a low consult rate."** Asking for consultations in the system prompt is worth trying, followed by a new measurement. Anthropic's suggested prompt made no clear difference for Claude Sonnet 5.5 on 20 SWE-bench Pro problems.

**"Frequent consultation means a bargain."** On an internal agentic-coding benchmark, Claude Opus 5.5 at `high` consulted Claude Fable 5.1 about 1.4 times per attempt and reached 90.1%. The 1.7-point gain over the executor alone was at the edge of run-to-run noise and cost $2.92 per attempt, about 2.1 times the executor's cost. The result sat about on Opus 5.5's own effort curve, meaning that more effort buys about the same.

**"One evaluation settles it."** Each model release shifts the capability gap and the price ratio between executor and advisor, so recheck the pairing every time.